The evening before leading a lab, Sunita, a workshop facilitator, wants to confirm the exercise behaves as intended without guessing at test questions.

The account-intelligence breakout of Anthropic's Agent SDK workshop has five validation checks. After running `./workshop breakout account-intelligence`, she tries each one. The default task, A-2201, with the starting prompt should flag the risk from the departing executive sponsor. A-2201 with the prompt stripped to "summarize the account" should demonstrate the miss. A-3340 (Azurite Clinical Networks) is an obvious at-risk case and should be easy. A-1908 (Glasswick Content Works) should surface the expansion opportunity from interaction INT-0876.

The last check is a ranking question: "Review all four accounts, which needs attention first?" The agent should put A-2201 at highest priority despite its strong metrics.